Imagine a Compliance Access Key created in claude.ai after June 2026 in one organization, aimed at a project held by a second organization. For projects in the new projects experience, the Claude Compliance API lets that key delete only where it was created, so the call can fail. Using a key that covers nothing but the project's organization resolves the problem. The failure is recognizable as a 403 that has no error code and a message starting with `Your API key can delete this kind of`.